Serving Claude to customers through a cloud platform doesn't change where you fetch Anthropic's zero data retention (ZDR) eligibility list. The requests for it succeed only on the Claude API, so make them from your organization there. Finding a version and downloading its file are both beta requests that require `platform-efs-attestation-2026-11-05`; with the SDK or the CLI, that beta is sent for you. In Python, the two calls live on `client.beta.user_profiles.eligibility_lists`, and the download looks like this:

```python
client = anthropic.Anthropic()

file = client.beta.user_profiles.eligibility_lists.download(
    "elst_011CZkZEw1jJdr7oATSiWoB2"
)
```